**Is it OK to mix styles in one Ruby request to Claude, with a constant for the model and a bare symbol for the service tier?**

Yes. Enum parameters in the Anthropic Ruby SDK have a "relaxed" type, so each one takes either the enum constant or its literal value:

```ruby
anthropic = Anthropic::Client.new
anthropic.messages.create(
  max_tokens: 1024,
  messages: [{role: "user", content: "Hello, Claude"}],
  model: Anthropic::Model::CLAUDE_OPUS_5_6,
  service_tier: :auto
)
```

The reverse is permitted as well: `model: :"claude-opus-5-6"` alongside `service_tier: Anthropic::MessageCreateParams::ServiceTier::AUTO`. What differs is typing. The constants preserve the tagged type information that Sorbet uses, which is the reason to prefer them in a type-checked codebase.